A hiking app tidies short trail notes with Apple's on-device model, which is handy where there's no signal. Now users want week-long itineraries drawn from long guidebook text and current web information, and the developer fears a second AI code path.

Apple's on-device model is fast, private and works offline, but it is sized for lightweight jobs such as those notes. Claude fits when a task needs larger context, frontier reasoning, or server-side tools like web search and code execution. Claude for Foundation Models, a beta Swift package for the OS 27 betas, exposes Claude through the same `LanguageModelSession` API, so switching comes down to the `model:` argument:

```swift
let model = ClaudeLanguageModel(name: .sonnet5, auth: auth)
let session = LanguageModelSession(model: model)
```

This session uses Claude Sonnet 5 with the credential in `auth`. Server-side tools are configured through the initializer's `serverTools` parameter. Note-tidying sessions keep the on-device model.